The monthly bill went up after a podcast-hosting service moved its backend repair agent from Claude Opus 4.8 to Claude Opus 5, and the developer suspects a misconfiguration. Nothing has to be broken for this to happen. Most upgrades in Anthropic's coding tests cost less per solved task, but this one did not.

On Anthropic's 478-problem SWE-bench Pro subset, with both models at shipped defaults and priced as a customer is billed, Claude Opus 5 solved 12 more points of tasks than Claude Opus 4.8 and cost 21% more per solved task. The comparison rests on two Opus 5 runs and a single Opus 4.8 run, all from August 2026.

The developer should track two numbers for each model on the service's own tasks: the share solved and the cost per solved task. Those show whether the added fixes justify the higher price.